**Four questions to send to your Git host's administrator**

Before agents on a self-hosted Claude Managed Agents server can work in your repositories, the Git host has to fit the way the server connects. This message collects what the operator needs.

> Hello,
>
> We're connecting an agent server to Git. Can you answer these?
>
> **1. What are the exact hostname and port?** Our allowlist, `git.allowed_hostnames` (`CMA_GIT__ALLOWED_HOSTNAMES`), has no default, and the server takes no repositories until we fill it. It compares names exactly. We can't write a wildcard, and `example.com` wouldn't cover `code.example.com`. A bare name permits port 443. For a different port, we write it into the entry, as in `git.example.com:8443`, and that entry permits only that port.
>
> **2. Does the name resolve to a private address?** If it does, we also add it, without the port, to `git.private_hostnames`, which can be set only in the settings file. For a name missing from that second list, the server dials public addresses only.
>
> **3. How does the host accept tokens?** The server uses HTTP Basic authentication, with `x-access-token` as the username and the token as the password. The host must accept that pairing.
>
> **4. Do any of our repositories depend on SSH, Git LFS, a redirect or a subgroup?** SSH and Git LFS aren't supported. Redirects are refused, including the one left behind when a repository is renamed. A URL must consist of one owner and one repository name, so a project inside a GitLab subgroup can't be used.

If the replies are "`git.example.com`, port 8443, private address", the YAML settings file gets this block:

```yaml
git:
  allowed_hostnames:
    - git.example.com:8443
  private_hostnames:
    - git.example.com
```

Restart the servers after the edit, and check that they started.